**Taking the web tools away from a file-defined agent**

Turning off web access for a Managed Agents agent takes two entries, one for fetching pages and one for searching. Both go in the YAML frontmatter of the agent's Markdown file, which `ant apply` (2.18.0 or newer of Anthropic's `ant` CLI) syncs to the Claude API. Each entry names a tool and sets `enabled: false`. They sit under `configs`, next to `default_config: {permission_policy: {type: auto}}`, in the tool whose type is `agent_toolset_20260401`.

```markdown
---
name: Summarizer
model: claude-sonnet-5-6
tools:
  - type: agent_toolset_20260401
    default_config: {permission_policy: {type: auto}}
    configs:
      - {name: web_fetch, enabled: false}
      - {name: web_search, enabled: false}
---
```